**To cut down on requests, I buffer finished tool results until the agent's next tool call shows up. Occasionally it never does. Why?**

Your buffer and the server may be waiting on each other. In a Claude Managed Agents session with async tools (beta), where the agent keeps working while its tool calls run, the server can hold back a call until you answer others. The call that your client is waiting for may be held until the buffered results are sent.

Drop the buffer and answer each call without waiting for more calls. Send `user.custom_tool_result` when a custom tool completes, and send `user.tool_confirmation` once you have decided on a call that asks for approval. These answers can be sent while the session is `running`.